`"fallbacks": "default"` selects default routing in server-side fallback, a Claude API beta that accepts this value under `server-side-fallback-2026-07-01`. The category of the safety classifier's refusal determines which model runs next. Anthropic defines this routing per model and can change it. It is one level deep, so when the selected model also declines, that second refusal is what you receive. Default routing has no entry to carry settings, so a developer who needs control over the fallback model's settings names models in a list.